**Strict tools, JSON output formats and dropped streams**

Strict tools and JSON output formats are the exception to the SDK thread helper's usual dropped-stream rule on message threads (beta). Ordinarily, when the part of a response that the helper kept ends in tool calls, you answer those calls in your next message. With a strict tool or a JSON output format, leave the calls unrun and don't continue the thread. Send a create request that omits the response and ends with your last message. If the helper's params end with that `assistant` message, remove it from `messages` first.